Timing and position decide whether one particular omission is harmless on the Claude API. From the very first replay of the turn, the client drops these block types where they precede the last `fallback` block: `thinking`, `redacted_thinking`, client-side `tool_use`, and `server_tool_use` blocks that are unpaired. The `fallback` block itself is not moved. An audit of preserved thinking, the verification of thinking blocks sent back in later requests, should not report this as a prefix break: it is the handling that the Refusals and fallback page requests, and that page's "Continuing the conversation" part has the complete list.